https://platform.claude.com/settings/opentelemetry is the Claude Console page that lists OpenTelemetry destinations, the OTLP endpoints that receive Claude API spans. With the **Workspace** filter showing **All**, click a destination to open it. Its page lets you edit settings and click **Save**, click **Disable** or **Enable**, or choose **Delete** in the **More actions** menu. Changing destinations requires the admin role.